**Q: Hi, first time doing this! My skill's files are spread over two separate folders, and SKILL.md is tucked inside a subfolder of one of them. Can I upload all that as a new version through the Claude API?**

Not in that layout. The beta Create Skill Version endpoint, `POST /v1/skills/{skill_id}/versions`, sets two rules for the files you send in its `files[]` form-data parameter:

1. All of the files must be in the same top-level directory.
2. The upload must include a SKILL.md file at the root of that directory.

Your arrangement breaks both rules. Gather the contents of the two folders under a single top-level directory, then move SKILL.md out of its subfolder so that it sits directly in that directory.